The `update` method under `$client->beta->sessions->resources` swaps in a new token for a GitHub repository that an existing Claude Managed Agents (beta) session has mounted. In the Anthropic PHP SDK its first argument, the ID of the repository resource, is positional. The session's ID follows as the named argument `sessionID`, and the replacement token as `authorizationToken`.

```php
$client->beta->sessions->resources->update(
    $repoResourceId,
    sessionID: $session->id,
    authorizationToken: 'ghp_your_new_github_token',
);
```